Odile runs a small landscape design practice and has been talking through ideas for a courtyard with Claude. She would like that back-and-forth to end in something three-dimensional she can work with, and she already uses SketchUp for her drawings.

What fits her case is the Trimble SketchUp connector for Claude, which appears in the Claude marketplace. Its stated purpose is to "create and iterate 3D models for use in SketchUp." Trimble's listing describes the connector as turning a conversation into a 3D model, so the discussion Odile is already having becomes the starting point for the model itself. She adds it from the listing with the Add to Claude button, and the models that come out of it are meant for use in SketchUp, the program she works in.